**Comparing Claude Team, Claude Enterprise and Claude for Government for public-sector use**

Anthropic's Claude for government page describes three plans with different administrative controls, and it states the FedRAMP status of two of them. FedRAMP is a certification for cloud services.

| | Claude Team | Claude Enterprise | Claude for Government |
|---|---|---|---|
| SSO (single sign-on) | Yes | Yes | Yes |
| SCIM provisioning | No | Yes | Yes |
| Audit logging | No | Audit logs | An audit log |
| Other controls listed | Domain capture | Domain capture, role-based permissions, custom data retention, the Compliance API, an option for US-only inference | Seat tiers and spend caps, in its own admin portal |

Claude for Government is Anthropic's FedRAMP High offering. It comes with admin-managed connectors (Microsoft 365 among them), web search and skills. It has not reached full feature parity with Claude Enterprise, and the two gaps Anthropic gives as examples are that it has no web-based experience and no mobile access.

Claude Enterprise is in a different position. Anthropic says its enterprise-level security features meet many standards of highly regulated industry, and it describes the plan as appropriate for government uses that don't require FedRAMP authorization. The plan is not FedRAMP authorized today. Anthropic is pursuing FedRAMP Moderate authorization for it through the FedRAMP 20x program and is listed as "in process" on the FedRAMP Marketplace, but it has no confirmed timeline to share yet.

The level being pursued for Claude Enterprise is Moderate, while Claude for Government is already authorized at High.